Pressed for time, a physician tries to jump straight to drafting a protocol without doing the earlier setup and background research. With the clinical-trial-protocol skill from the anthropics/healthcare repository, Step 2 (Protocol Foundation) depends on waypoint files, the saved results of earlier steps. If they are missing, the skill shows this message:

```
Error: Required waypoint files not found.
Cannot draft protocol without previous phase data.
Please run steps in order (Step 0, Step 1, then Step 2).
```

The remedy is to run Step 0 and Step 1 first, since Step 2 reads `waypoints/intervention_metadata.json` and `waypoints/01_clinical_research_summary.json`.

He may instead decide to decline the foundation for now. In that case the skill reports that the step was skipped at his request, Step 2 is not completed, no waypoint files are created, and he can return to the step later.